**Q: We're seeing extra requests to our provider when Cowork tasks run in Auto mode, roughly one per shell command. Expected? This is Claude Desktop on a third-party (3P) deployment.**

Yes. For third-party deployments, Claude Desktop v5.1231.0 (2026-11-10) changed Cowork tasks in Auto mode to wait for Auto mode's check before each shell command. That check is usually one more request to your provider, which matches the pattern you're seeing. The check also decides whether the command executes. A command that the check blocks does not run, and a command that it cannot check does not run either.